A 400 error appeared the moment a wedding-planning app upgraded the model that builds seating charts. That model consults a second one for guidance on tricky family arrangements. The developer had changed the first to Claude Fable 5.2 and left the second on Claude Fable 5.1.

The arrangement is the advisor tool, which is in beta. The executor is the model doing the work, and the advisor is the model it consults. The old pairing was valid because a Claude Opus 5 executor accepts several advisors, including Claude Opus 5 and Claude Fable 5.1. A Claude Fable 5.2 executor is stricter. It works only with Claude Fable 5.2 or Claude Mythos 5.2, and every other advisor produces a 400 error.

The fix is to update both names together, setting the advisor's `model` to `claude-fable-5-2` or `claude-mythos-5-2`. Claude Mythos 5.2 is limited to organizations verified through Anthropic's verification programs.